**Q: After tuning against our eval, the support bot we built on the Claude API hands nearly everything to a human. Its escalation score is perfect. What went wrong?**

Check whether the eval contains only cases where escalating is correct. If so, a bot that always escalates scores perfectly, and tuning pushed it that way: one-sided evals produce one-sided optimisation.

Cover both directions by adding cases where the bot should handle the request itself and is marked wrong for escalating. Search works the same way. Testing "does the agent search when it should" also needs "does the agent not search when it shouldn't," or an always-search agent gets full marks. Refusals and tool use need the same paired coverage.